Priya, a backend developer, closed her terminal on Friday in the middle of a login rewrite. On Monday she wants to return to the same isolated copy of the project, and she worries that repeating her start command will make a duplicate folder.

She can run the same Claude Code command again. A git worktree is a separate working directory with its own files and branch, and the `--worktree` flag starts Claude in one by name. When a worktree with that name already exists, Claude Code opens it and does not create a new one.

```bash
claude --worktree feature-auth
```

The reopening does not always succeed. Claude Code may stop with an error containing `belongs to a different repository` or `is a leftover worktree`. If Priya sees either phrase, Claude Code has stopped instead of opening the existing directory.